**Q: My developer keeps asking which pages on our site have problems, and I have no idea how to find out. Could the Ubersuggest plugin in Claude help?**

Its site audit feature is meant for this. The Ubersuggest plugin's Claude marketplace listing says you can run a crawl of your site, which is an automated pass through its pages, and track the crawl's progress. You then get the list of technical issues along with the affected URLs, the addresses of the pages involved. The plugin also offers PageSpeed performance audits. To get started you connect your Ubersuggest account, and data access follows the limits of your Ubersuggest plan.